**I typed the `role` field from List Users as an enum with just `admin` and `user`. Is that enough?**

It isn't. In the Claude API, each `OrganizationUser` returned by the List Users endpoint (`GET /v1/organizations/users`) has a `role` of type `OrganizationRole`, which has nine possible values:

- `admin`
- `billing`
- `claude_code_user`
- `developer`
- `managed`
- `membership_admin`
- `owner`
- `primary_owner`
- `user`

Cover all nine so that your code can handle any member it receives. If you also filter requests with the `roles[]` query parameter, the accepted values depend on organization type: Console and API organizations take `user`, `developer`, `billing`, `admin` and `claude_code_user`, and Claude Enterprise organizations take `user`, `owner`, `primary_owner`, `membership_admin` and `managed`.